In earlier eval runs of a Claude-powered code-migration agent, some attempts finished almost instantly with a score of 0. The developer has been deleting the suspicious ones by eye after each run, which lets her knowledge of the scores shape what gets removed.

For hill-climbing, the loop of changing an app and rerunning a fixed eval, the remedy is a pre-registered scrub predicate. This is a rule for identifying anomalous zeros, decided before the scores exist. One example flags any attempt that completed with score 0 at a wall-clock time and request count far below the task's normal floor.

She writes down such a rule for her migration tasks ahead of the next runs and applies it as written. Her report gives both figures: the raw score with every attempt included, and the scrubbed score with the flagged attempts removed.